**Q: `max_jwt_lifetime_seconds` and `token_lifetime_seconds`: same knob, two names? Azure, Claude API federation.**

They are separate settings, on separate resources, for separate tokens in Anthropic Workload Identity Federation.

`max_jwt_lifetime_seconds` belongs to the federation issuer and concerns the incoming token. It caps how long-lived a Microsoft Entra JWT may be and still get exchanged. Managed identity workloads need `86400` there, which also keeps a leaked Entra token exchangeable for longer.

`token_lifetime_seconds` belongs to the federation rule and concerns the outgoing token. It sets the lifetime of the Anthropic access token that the exchange returns, `600` in the Azure example rule. It says nothing about the Entra token's lifetime, and the SDK refreshes the access token for you.